**Where do a self-hosted server's spending figures come from?**

Anthropic's list prices, as of the release that you installed, are the default rates on a self-hosted Claude Managed Agents server. An operator can replace them with custom prices, and has to do so before running time can be counted or before a budget can work with the organization's own model ID. The feature that relies on these server-side prices is session budgets.